A replacement description for the subagent tool is worth writing only when Claude Fable 5.2 over-delegates, meaning it starts more subagents than the tasks call for. It pays off most in a harness that already invites delegation and in which subagents account for a large share of token use. Where the tool has a plain description and no other prompt asks for delegation, a new one is likely unnecessary.